Orchestrator designs on the Claude Platform put one model in charge of handing subtasks to subagents, up to 25 at a time. With subagents on the next model down, Anthropic measured a cost about a third lower than the orchestrator's model alone at its default effort. That result applies to work larger than one context window, where no quality loss was measurable; the tested pairing was Claude Opus 5.5 with Claude Sonnet 5.5 subagents. For routine work, measure before adopting the strategy.